When a Claude Enterprise user needs to draft a document, write code, produce an analysis or build a visualization, the work can be created inside a conversation with Claude and revised there over several iterations. The result does not have to stay in that conversation, because it can be exported and shared. The feature that supports this way of working is called Artifacts.